Subtitle translation for a twelve-episode series takes a while, and a localization team wants Claude to hear about each completed episode instead of only the end. Async tools on the Claude Messages API allow progress updates, but Anthropic's Python async tool loop tutorial sends none, so two parts need changing.

The code that waits for and collects results reacts only to calls that finish. It has to handle new output as well.

The helper that adds results to `messages` must follow the rules for what to send after a response that was left out of the history. For that, it has to tell a call's first running result from a progress update. Checking `status` won't work, since it is the same in both. Whenever the helper skips an update, the application keeps that output and sends no request.